**What produces each of Claude's answers?**

The owner of a small bakery asks Claude for a supplier email in the morning, a flour conversion at noon and a shop-window slogan in the evening. The three replies look so different that he assumes a separate mechanism handles each kind of request, and he would like to know whether that guess is right.

One process lies behind all three. AI models like Claude work by prediction, and a prediction process is behind every output the AI produces, whether that output is an email, a conversion or a slogan. For a breakdown of that process, he can watch the Claude Academy video tutorial "What happens when you talk to AI?", which takes 5 minutes and is available at https://academy.claude.com/tutorials/what-happens-when-you-talk-to-ai.